**Q: Employees keep signing up for their own Claude accounts with their work email. Can we stop that?**

Yes, once your domain is verified. After domain verification, the step in single sign-on setup that proves your organization owns its domain, a **Restrict organization creation** toggle appears under **Security** on the **Organization and access** settings page in Claude (claude.ai/admin-settings/organization). Turning it on prevents users from creating new Claude or Claude Console organizations with your verified domains, and that includes personal accounts. If you don't see the toggle, check whether your domain shows the green "Verified" badge yet.